**Decision guide: how much of a research project to fix in advance**

The Intuition Pumps for Scientific Problem Ideation skill, part of Anthropic's bio-research plugin, helps a scientist decide how tightly to define a new project. Its principle "Fix One Parameter at a Time" says that constraints engender creativity and that too many of them prevent it.

*If nothing is fixed yet:* the skill warns that a goal such as "I want to do impactful work in cell engineering" leads to paralysis. Fix one parameter.

*If more than 2 parameters are fixed before starting:* the plan may be over-constrained. The skill's example is using spatial transcriptomics to study antigen-presenting cell and T cell interactions in the tumor microenvironment, which fixes technique, cell types and context, so that one failed assumption fails the project.

*If the plan has only one route:* apply "Think in Ensembles." Under this principle the scientist is choosing a family of possible projects rather than one path, which makes flexibility essential.

The decisions are recorded on Page 2, the Critical Analysis, of the skill's Problem Ideation Document. Its Fixed vs. Floating Parameters entry labels as fixed whatever must stay constant and as floating whatever can adapt. Its Key Assumptions & Risk Assessment entry lists biological assumptions apart from technical ones and gives each a risk level of 1 to 5. The same page also holds Traps Avoided, Alternative Approaches (Plan B and Plan C), Literature Context, and Next Steps, which are the first 3 concrete experiments or analyses.